**Other ways to investigate an unreadable flagged message**

After troubleshooting fails to make a flagged message readable through the Safety Cases API, two fallbacks remain. A workspace with a Case bucket may hold the message's Transcript there, and your own logs cover the situation where no Transcript exists. To find where a Transcript sits in the Case bucket, open the Safety Case file and read `transcripts[].object_key`.